**My report on resolved admin requests breaks because some records have no requester ID and no role. Is the data corrupt?**

No, both fields are optional on the Compliance API `admin_request_resolved` activity, which `GET /v1/compliance/activities` returns when a request for admin action is approved or dismissed.

`requester_user_id` identifies the member who filed the request, and it is unset for request types that no member account filed. `requested_role` is the role the member asked for, which applies when the request was for a role. Each field is typed as an optional string or null, so your report should cope with either one being missing or null.